# Questions and answers: which project ID do Claude project tags need?

Project tags (beta, Claude Enterprise) label projects with codes for spend reporting. A project has two identifiers, and each tool expects a particular one.

**Is an ID needed to tag a project by hand?** No. A person with "Can edit" access opens the project, clicks "Add tag" under Tags, chooses the tag, and picks or enters a value. All users in the organization can see names and values, so they should contain nothing sensitive.

**Which ID does Claude Code use?** The one in the project's URL, following `/project/` and ending at any question mark. It goes in a repository's `.claude/settings.json`, which applies once the folder is trusted, or in `~/.claude/settings.json` for every repository:

```json
{ "attributionProject": "PROJECT_ID" }
```

Without it, usage goes untagged silently. Invalid JSON, even a stray comma, can break Claude Code on that computer.

**Which ID does the Admin API use?** The `claude_proj_` ID, never the URL one. This API is in beta:

```
POST /v1/organizations/apps/projects/claude_proj_.../tags
anthropic-beta: ce-project-tags-2026-10-09

{"tags": {"cost_code": "CC-1042"}}
```

**Where do `claude_proj_` IDs come from?** From `GET /v1/organizations/analytics/apps/chat/projects?date=YYYY-MM-DD`, which needs the Analytics API turned on, the `read:analytics` scope, and a date at least a day old. It lists only projects with chat activity that day.

**Does a correct ID guarantee tagging?** No. Tags don't apply to Claude Code through Amazon Bedrock, Google Cloud Vertex AI, a gateway, or an API key, or on the web outside new-version projects. The Claude API, Claude Console, Claude for Office, Claude in Chrome, Claude Design, Slack, Microsoft Teams, Artifacts, and voice mode are excluded too.